Getting the full diagnostic for a failed load of server-managed settings in Claude Code takes one command: `claude doctor` or `/status`. The second of these is also how to check the sign-in when the reported cause is authentication. When the cause is the network, confirm that `api.anthropic.com` is reachable from the machine. These are the recovery steps for the "Remote managed settings failed to load" warning.